Python code that updates Claude's settings in a Slack channel can build its client without passing a key, as below, because the key is supplied in `ANTHROPIC_API_KEY`.

```python
client = anthropic.Anthropic()

channel = client.beta.organization.claude_tag.slack_channels.update(
    "slch_011CZkZmRt4vNq8sHbYw2KdX",
    settings={"enabled": False},
)
```

For this call to the Claude Tag API (beta, Claude Enterprise only), and for channel lookups too, the value stored in that variable must be an Enterprise Admin API key.